**Parsing responses that may have no thinking**

After a migration, some Claude Sonnet 4.6 responses can arrive with an answer and no thinking block. A parser that assumes thinking is present should select content by type. For a Messages API `response` in the Python SDK:

```python
for block in response.content:
    if block.type == "text":
        print(block.text)
```

The assumption came from extended thinking (`"enabled"` with `budget_tokens`), where every assistant turn opens with thinking. The mode that skips thinking when a request doesn't call for it is adaptive thinking.